A release engineer's pipeline starts a fresh container and runs a single `claude -p` prompt that depends on a plugin. Some runs succeed, while others act as if the plugin isn't there. He tried adding a throwaway first prompt to give it time.

The inconsistency comes from timing. In Claude Code's non-interactive mode, started with the `-p` flag, plugins install in the background and may not be available on the first turn. Setting `CLAUDE_CODE_SYNC_PLUGIN_INSTALL` to `1` makes Claude Code wait for plugin installation to complete before the first query:

```bash
export CLAUDE_CODE_SYNC_PLUGIN_INSTALL=1
claude -p "Draft release notes for this branch"
```

With the variable in his pipeline's environment, his real prompt goes out only after installation completes, and he can delete the throwaway step.